**Q: Is Palo Alto Networks one of the companies building on Claude? What do they use it for?**

Yes. Anthropic's Claude Platform customer case study on Palo Alto Networks describes the company as the world's largest cybersecurity company and lists its location as North America. Palo Alto Networks runs Claude on Google Cloud, with Google named as the partner in the case study. The purpose is developer productivity: the company uses Claude to help engineers across its global engineering organization work more effectively, and it does so while keeping to its stringent security standards. The deployment is therefore aimed at the company's own software development.